The "Fast Decision Tree" in the Video SDK Windows runbook of the partner-built Zoom plugin (anthropics/knowledge-work-plugins) maps symptoms to likely causes. Its first entry reads: "Join fails immediately -> invalid/expired token or session field mismatch." The token in question is the backend-generated session JWT, and the session fields that the runbook names elsewhere are `sessionName`, `userName` and role type.